Two receipts from Anthropic in the same month can be explained by separate billing on web-purchased Claude Pro, Max, and Ultra plans. One receipt is for the plan itself. The other appears when the subscriber has usage credits enabled and credits were added, whether the subscriber added them or auto-reload bought them automatically. Usage bundles are billed the same way, outside the subscription charge. This second document is a usage credit receipt, and each credit purchase produces one.